**How to start running Claude in a CI/CD pipeline**

These steps follow the CI/CD play in Anthropic's AI-native SDLC playbook (August 21, 2026) and are addressed to the platform engineer.

**1. Put the gates in first.** The prerequisites are Claude in the PR review loop and hooks as approval gates, meaning scripts that run before Claude acts and can allow, ask or block. The gates must exist before automation accelerates anything through them.

**2. Assemble the infrastructure.** You need a CI platform with claude-code-action installed, or any runner that can call `claude -p`. Model access comes through the API, or through Bedrock, Foundry or Vertex where traffic must stay on the organization's cloud agreement. Add MCP servers for the deployment targets and a sandbox profile for agent jobs with no standing production credentials.

**3. Begin read-only.** Use `claude -p` in a pipeline job to triage a failed build, summarize a flaky test or draft the changelog. The playbook's example runs only on failure and appends its output to triage.md:

```yaml
- name: Triage failed build
  if: failure()
  run: >
    claude -p "Read the build log at out/build.log. Identify the most
    likely cause, say whether the failure looks flaky or real, and write a
    three-line summary for the PR thread." >> triage.md
```

**4. Add write steps behind the existing gates.** Suitable jobs are fixing lint, updating generated docs and addressing review comments via @claude mentions. Everything the agent writes arrives as a PR through branch protection, and it has no route to push to main.

**5. Sandbox the jobs.** They run in containers under a network policy with short-lived scoped tokens, and by default hold no production credentials.

**6. Measure.** The leading indicator is the share of pipeline failures triaged without paging a human, taken from the CI/CD pipeline logs. The lagging indicator is the DevOps Research and Assessment (DORA) measures that the CI system and deployment tooling already emit.